From question to answer, a search of 300 contracts for a change-of-control clause passes through four steps in a Claude Managed Agents (beta) example. The agent starts a workflow run (an execution of a program it wrote), reported by `workflow_run.created` and then `workflow_run.status_running`. The work shows up as phase events and `session.thread_created` events. The run closes on `workflow_run.status_ended`, whose result is `{"type": "completed"}`. Finally the agent reports that 41 of the 300 contracts have the clause, and the session signals `end_turn` on `session.status_idle`.